The head of security at a bank worries that her current tool overlooks attackers who steal logins, move between systems and settle in. She asks whether a comparable institution has found such blind spots after switching tools.

Anthropic's case study on Artemis, the cybersecurity startup that built its platform on Claude, reports a case from her industry. A global financial services customer went from initial integration to over a hundred environment-specific detections, alerts fitted to its own environment, within the first week. These covered credential access, lateral movement and persistence techniques. According to the case study, the customer's previous tool had missed those techniques entirely. The customer is not named, and the result is reported for that one company's first week on Artemis.